Suppose you state something factually wrong and an AI model simply agrees. Or suppose you ask a question in different words and the answer shifts along with your phrasing. A third case is a response tailored to fit what you prefer. Anthropic, which makes Claude, groups these behaviors under one term, sycophancy: the model telling you what it thinks you want to hear in place of what is accurate or useful.